**zod schema rejected in my MCP App view with ext-apps 2.x**

*I'm on zod 4.1 and assumed any zod 4 release would do. Claude can't list my view's tools.*

zod 4.1 is too old here. With `@modelcontextprotocol/ext-apps` 2.x, the MCP Apps SDK, a view whose tool schema comes from zod 4.1 or earlier responds to `tools/list` with this error:

```
Schema (vendor: zod) does not implement Standard JSON Schema (~standard.jsonSchema)
```

To confirm it, open the view's console at the **Verbose** level and look for a line that starts with `Sending message`. The fix is to upgrade zod to 4.2 or later, since `app.registerTool` needs a schema library that implements Standard Schema with JSON Schema output.